A developer who is writing a Claude Code plugin may need to create skills, hooks, commands and agents, the four kinds of component that plugins collect. Anthropic's official repository has a plugin with skills for creating each of them, named plugin-dev. "Building plugins" is the codebase signal that leads the claude-automation-recommender skill, in the claude-code-setup plugin, to suggest it.